Code that already calls `claude-opus-4-6`, `claude-opus-4-7`, `claude-opus-4-8` or `claude-opus-4-5-20251101` can ask for a response that matches a JSON schema without switching models. The same holds for code that calls `claude-opus-5`, `claude-opus-5-5` or `claude-opus-5-6`. These seven are the Opus models on which a schema sent with the request shapes Claude's reply. The stable Claude Platform feature that they all support is called structured outputs.